# Developer questions about signing in to Claude Code through the Claude apps gateway

The Claude apps gateway is a service that an organization hosts itself. Developers sign in to Claude Code with the corporate identity provider (IdP), and the gateway holds the credential for the model provider.

**What does my organization learn about my usage?**
Its telemetry collector receives usage data that carries your identity, your token counts, and the model.

**Does the gateway keep my prompts or Claude's replies?**
The gateway itself neither logs nor stores prompt or completion content. That isn't the whole picture, though. For each telemetry destination, the organization chooses whether to collect richer signals such as logs and traces, and those can include prompts, responses, commands, and file paths.

**How does the telemetry get there?**
The gateway relays it to each destination with the OpenTelemetry Protocol over HTTP (OTLP/HTTP), encoded as either protobuf or JSON. Every export is identity-stamped. The gRPC variant of OTLP is not supported.

**Who decides which models I can use?**
Your IdP group determines that, and the gateway enforces it on the server. In a session signed in through `/login`, a request for a model that the policy doesn't grant returns 400, and the `/model` picker shows only the policy's `availableModels` allowlist.

**Are managed settings enforced in the same place?**
No. Managed settings, the administrator's policy for Claude Code, are also selected per IdP group, but the gateway only delivers them. The Claude Code CLI on your machine is what applies them, at the managed settings tier.